**`ALLOWED_ORIGINS` and CORS in the copilot-kit-ag-ui demo**

`ALLOWED_ORIGINS` governs CORS (cross-origin resource sharing) on the server of the copilot-kit-ag-ui demo in Anthropic's claude-quickstarts repository. When it is set, an allowed origin gets the `Access-Control-Allow-Origin` header echoed back, and any other origin gets no such header. The demo's `verify` skill for Claude Code tests this by sending an `OPTIONS` request that includes an `Origin` header.